A patch is what a developer reviews after auditing prompts in Claude Code, not a rewritten prompt. This diff hunk comes from a support-desk example:

```text
-After any refund or escalation, verify twice before submitting: re-fetch
-the order, re-check every figure in your reply against the fresh lookup,
-and review the reply a second time for errors.
+Before submitting a refund or an escalation, re-fetch the order and confirm
+every figure in your reply matches the fresh lookup.
```

The run also listed its intentional non-changes: the quality bar, the refund window, and the tone requirement. The command behind this output is `/claude-api prompt-audit`, which presents the diff after its findings.